Advisor consultations, in which an executor model asks a second model for guidance, were counted on Anthropic's internal agentic-coding benchmark. A Claude Opus 5.5 executor with a Claude Fable 5.1 advisor requested 1.39 consultations per attempt and received 1.35. The earlier pairing, with a Claude Opus 5 executor, averaged about two per attempt. Consultations can fail: the advisor was turned away under load in 279 of the Claude Opus 5.5 pairing's attempts, which were re-run, and attempts whose consults timed out were kept.